A financial firm that wants advice on rolling out Claude inside its own organization can find tips on that subject in an Anthropic guide. The same document goes through the products one by one and presents examples of customers from across the financial industry. Its title is "Claude for the financial industry", and Anthropic publishes it on claude.com.